**I've got an Admin API key for our organization, so I figured it would let me drop a service account from a workspace. Is that the right credential?**

No, an Admin API key won't work for this call. The Claude API's Remove Workspace From Service Account endpoint, `DELETE /v1/organizations/service_accounts/{service_account_id}/workspaces/{workspace_id}`, does not accept Admin API keys. It requires an OAuth access token that carries the `org:admin` scope. You can get such a token by running `ant auth login --scope org:admin`, or through a workload identity federation rule. Send the token as the bearer value in the `Authorization` header of the DELETE request.